# Troubleshooting: a Managed Agents session with async tools stays `running` but says nothing

**Applies to:** Claude Managed Agents sessions created with async tools enabled, where the agent can leave scripts open while their tool calls run.

**Cause 1: the agent is working and its text isn't surfacing.** A reply can be held until a script produces output. Text in a response that also starts a script, or waits for one, might have no `agent.message` event at all. Sending a message that asks for a report raises the chance of getting one.

**Cause 2: a refusal or error stopped the agent, and its scripts are still open.** Look through the `session.error` events. A refusal is reported only on an idle, and that idle might never arrive. On each idle that does arrive, including one with `requires_action`, check whether `stop_details.type` is `refusal`.

**Why it matters.** Runtime accrues for as long as the session is `running`, even if the agent is merely waiting on a script or a server-run call. It can also accrue while the server has scripts paused because the agent has a lot of unread output.

**Fix.** Send a `user.message`, or send a `user.interrupt` to end the scripts. In Python:

```python
client.beta.sessions.events.send(session.id, events=[{
    "type": "user.message",
    "content": [{"type": "text", "text": "Report your progress so far."}],
}])
```

A message is also accepted at `requires_action`. Except after some stops, it neither answers nor cancels an open call, and the agent's reply can come before or after those calls end.

**If you get a 400.** At `requires_action`, a `user.message` and a `user.interrupt` in the same request are rejected, as is a `user.define_outcome`. A `user.message` is also rejected when the session is at its budget.